**When a Claude Code model ID includes a date**

To tell whether a model ID for Claude Code carries a date, look at the version number. A model at version 4.6 or later has a plain ID, such as `claude-fable-5-2` (Fable 5.2) or `claude-sonnet-4-6` (Sonnet 4.6). A 4.5 model has an eight-digit date at the end, and the date differs for each one: Sonnet 4.5 is `claude-sonnet-4-5-20250929`, Haiku 4.5 is `claude-haiku-4-5-20251001`, and Opus 4.5 is `claude-opus-4-5-20251101`.